**Ninety seconds early, sixty seconds minimum**

A cached Zoom access token expires from the cache 90 seconds before its stated lifetime ends, with a floor of 60 seconds, in the Zoom plugin's distributed meeting fallback architecture example:

```ts
await this.cache.put('zoom:s2s-token', value, Math.max(60, fresh.expires_in - 90));
```

Here `fresh.expires_in` is the token lifetime in seconds, and `value` holds the `accessToken` together with `expiresAtMs`, set to `Date.now() + fresh.expires_in * 1000`. This write happens after each refresh performed by the `TokenBroker` class.